A team new to packaging instructions for Claude may be tempted to write one large Skill covering everything it does. The better first move is a small Skill for each workflow. Later, once the organization sees which Skills are related, it can consolidate them into bundles built around roles. For Agent Skills at enterprise scale, this approach is summed up as "start specific, consolidate later."